An application that needs Claude to produce its output more quickly, and that can pay a premium price for the speed, has a dedicated option on Claude Platform. Supported models can generate as much as 2.5 times more output tokens each second when this option is used. The feature is called fast mode.